"Start the sandboxes" is a late step in restoring a database backup of self-hosted Claude Managed Agents, and three steps precede it in a fixed order. You first start the old release's server by itself. Next, you redo the changes made after the backup, such as archived agents and revoked environment keys. Then you copy out the `/workspace` files that you want to keep. The server runs alone at first so that the restored records can be corrected before sandboxes return. Starting the sandboxes permanently deletes the `/workspace` files of sessions created since the backup, even with idle cleanup off.